Mei, a network engineer at a game studio, built a short allowlist for the team's Claude sessions and assumed everything missing from it was unreachable. Then she noticed traffic to `code.claude.com`, which appears in none of her lists.

This is expected behind a self-hosted Agent Proxy. Sessions reach some hosts without any Claude Tag bundle, so omitting a host from every bundle doesn't always block it. Depending on the organization and the kind of session, the Anthropic hosts allowed by default include `code.claude.com`, the Artifact host `*.frame.claudeusercontent.com`, and `GET` and `HEAD` requests over HTTPS to `claude.com/docs`, `claude.com/blog`, and `claude.com/resources/articles`.

To close one of these, Mei needs an explicit block. She can add the host to a bundle as a blocked domain, which overrides the default in sessions that bundle applies to. A request hook blocks the host in sessions with or without a bundle. She also keeps runners under the runner egress rule.